**Managing Claude in Slack from code**

Each time a chain of veterinary clinics opens a new location, the IT lead adjusts how Claude is set up in the company's Slack by hand. A developer there would rather drive this from the internal provisioning tool.

The fit is the Claude Tag API, whose job is to manage Claude Tag in Slack. Two conditions apply before any code is written. First, the API is available to Claude Enterprise organizations only, so the clinic chain must be one. Second, the API is in beta, and each request carries this beta header:

```
anthropic-beta: experimental-claude-tag-2026-10-21
```

Without that header, every request returns `404`. The API also doesn't cover every task. Connecting a Slack workspace, for instance, stays in claude.ai.